# Troubleshooting a runner VM under the Agent Proxy egress rule

These entries apply to a self-hosted Claude Code runner on a Linux VM that uses the self-hosted Agent Proxy (public beta). Its outbound traffic is limited by the nftables rule in `/etc/claude-runner-egress.nft`, which the `claude-runner-egress` systemd unit loads.

**A network mount or tunnel fails.** The rule can break the VM's own SMB, VXLAN, WireGuard, and similar connections. Each one the VM needs requires an accept line above the final `drop` in the `output` chain, added before the rule is loaded:

```text
ip daddr <smb-server-ip> tcp dport 445 accept
ip daddr <tunnel-peer-ip> udp dport <peer-port> accept
```

**SMB DFS links or NFS referrals can't resolve host names.** This is the expected result of turning off the kernel's own DNS lookups, which the setup does with this command:

```bash
echo 'create dns_resolver * * /bin/false' | sudo install -D -m 644 /dev/stdin /etc/request-key.d/dns_resolver.conf
```

**The runner stopped after a rule change.** Stopping or restarting `claude-runner-egress` stops the runner, so replace the VM. Apply future edits with `sudo systemctl reload claude-runner-egress`.

**Running runners have no rule.** Someone may have started or reloaded `nftables.service`. Whenever that service is installed, active or not, its config (for example `/etc/nftables.conf`) must end with `include "/etc/claude-runner-egress.nft"`, added before the rule is loaded.

**Direct Anthropic API access disappeared.** Direct access means the runner reaches the API without the proxy. It is opened by adding a hosts entry for `api.anthropic.com` and putting the API's IPv4 inbound range in the rule's `direct_api` set:

```bash
sudo nft add element inet claude_runner direct_api '{ <api-range> }'
```

Any reload or reboot closes it again. For runners that register directly, write `elements = { <api-range> }` into the set in the rule file.